**Hi! I'm fairly new to the Anthropic Java SDK and we use its AWS module. Someone mentioned an "advisor" tool. When did that show up for us, and was it a finished, stable feature?**

The advisor tool reached the anthropic-java-aws module in version 0.2.0, released on 2026-04-09. That release added it to the module's API support as a beta feature, so it did not arrive as a stable one. It was the only feature listed for 0.2.0. The module is part of the Anthropic Java SDK in the anthropics/anthropic-sdk-java repository, and 0.2.0 is a number from the module's own changelog. The beta advisor tool came about a month before version 0.3.0 of 2026-05-11, which added the AWS client for Claude Platform on AWS.